**An encoding bug that macOS hides and Windows exposes**

Some script errors never show on a contributor's Mac yet break on a Windows machine. Non-ASCII characters in a PowerShell script are one case: the anthropics/financial-services CLAUDE.md calls the problem "invisible on macOS and fatal on Windows". Its remedy is to keep every `.ps1` file pure ASCII, for example by typing two hyphens, `--`, wherever an em dash would otherwise go. Enforcement falls to `check.py`, which gates such files.